# Troubleshooting the example listeners in the email-agent demo

These entries cover the TypeScript example listeners in the email-agent demo of Anthropic's claude-agent-sdk-demos repository. Each listener exports a `config` and a `handler` that runs on an event.

**The "Daily Email Summary" does not appear at 9am.** The `daily_summary` listener in `agent/custom_scripts/listeners/daily-summary.ts` declares `event: "scheduled_time"`, but its `ListenerConfig` does not say when to run. The timing belongs in the scheduler configuration, where the cron expression for this example is `"0 9 * * *"`.

**A scheduled handler cannot read `subject` or `from`.** Handlers for `scheduled_time` are not given an `Email`. In `daily_summary` the signature is:

```typescript
export async function handler(
  data: { timestamp: Date },
  context: ListenerContext
): Promise<void>
```

**A newsletter stayed in the inbox with no notification.** The `auto_archive_newsletters` listener runs `archiveEmail`, `markAsRead` and `notify` inside one try/catch block. An error there is caught and logged with `console.error("Failed to archive:", error)`, so check the console output for that text.

**An email was archived and labeled without any alert.** This is intended behavior in `smart_classifier`, the listener that has Claude categorize incoming mail. A `"spam"` category leads to `context.archiveEmail(email.messageId)` and `context.addLabel(email.messageId, "spam")`, after which the handler returns without notifying.

**`suggestedLabels` is missing from a classification.** The JSON Schema in `smart_classifier` defines `suggestedLabels` as an array of strings but does not require it. The `required` list is `["category", "priority", "suggestedAction", "reasoning"]`, so test for the field before iterating over it.

**A custom branch on the classification never runs.** Compare against the values that the schema's `enum` lists allow. `category` is urgent, newsletter, personal, work or spam. `priority` is high, normal or low. `suggestedAction` is archive, star, label or none. `reasoning` is a plain string with no fixed values.